An incident update can carry one of four statuses: Investigating, Identified, Monitoring or Resolved. Alongside that status, the top of the update records a severity from SEV1 to SEV4, who or what is affected, and when it was last updated. Below the header come what is known now (Current Status), a list of Actions Taken, Next Steps with an ETA, and a Timeline table pairing `[HH:MM]` times with events. This layout is the status update template of the incident-response skill in Anthropic's Engineering plugin.